**`agent.thread_message_sent` and `agent.thread_message_received`**

In multiagent Claude Managed Agents sessions, where subagents run on their own threads, `agent.thread_message_sent` and `agent.thread_message_received` represent cross-thread messages. The sent event carries `to_session_thread_id`, which identifies the destination thread. The received event carries `from_session_thread_id`, which identifies the thread the message came from. Both types belong to the `agent.*` namespace of received events.